**Batches of 50: collecting input for a TRES swap reprice**

Fifty records per page is the batch size used to keep the TRES `subTransaction` query from timing out when swap legs are gathered for repricing. Each record carries fields such as `amount`, `balanceFactor`, `fiatValue` and `isManualFiatValue`, along with the parent `tx` and its classification activity, and the `flowRule` with its `integrationAccount`. All pages are merged into one JSON file for an orchestrator script. This data-gathering step is part of the tres-asc845-swap-reprice-skill in the TRES Finance plugin for Claude Code.